# Cross-language reference: call and ID rewrites in /claude-api migrate

Teams that call Claude from several SDK languages see the same migration in different syntax. This reference covers three kinds of rewrite made by `/claude-api migrate`, the subcommand of the `claude-api` Agent Skill that moves code to a newer Claude model.

## Leaving the beta namespace

Beta header cleanup deletes headers that the target model doesn't require, with `interleaved-thinking-2025-05-14`, `effort-2025-11-24` and `fine-grained-tool-streaming-2025-05-14` as examples. It also switches the Messages API call back from the beta method to the standard one.

| Language | Beta call | Standard call |
| --- | --- | --- |
| General form | `client.beta.messages.create()` | `client.messages.create()` |
| Go | `client.Beta.Messages.New()` | `client.Messages.New()` |
| Java | `client.beta().messages().create()` | `client.messages().create()` |
| C# | `client.Beta.Messages.Create()` | `client.Messages.Create()` |
| PHP | `$client->beta->messages->create()` | `$client->messages->create()` |

Go uses `New()` where C# uses `Create()`, although both capitalize `Messages`.

## Replacing the model ID

Model IDs are swapped in every supported language. Typed SDK constants count as IDs too, so `Model.CLAUDE_OPUS_4_8` becomes `Model.CLAUDE_OPUS_5_5` in a move from Claude Opus 4.8 to Claude Opus 5.5. The skill does not edit a file until it has sorted that file into one of three classes: caller, model definer, or opaque string reference.

## Respecting the cloud platform

The skill detects code that targets a cloud platform and keeps that platform's ID format intact, such as the `anthropic.` prefix used on Amazon Bedrock. If a feature is unavailable on partner-operated platforms, the corresponding change is left out for that code.